"When exactly does a ticket land in the right queue?" The operations manager of a moving company puts this to her developer before writing the staff handbook for their new Claude-based ticket sorter.

The answer differs between the two ways of integrating Claude ticket routing. With a push-based service, the support ticket system sends a webhook event, and the routing service classifies the intent and routes the ticket after receiving that event. With a pull-based service, the code pulls the latest tickets on a given schedule and routes them at pull time, so a customer's note about a damaged wardrobe is routed when a scheduled pull picks it up.

For the handbook, this means that timing under the pull-based design follows the pull frequency, and a frequency set too low might be overly slow. Under the push-based design the webhook event is the trigger, and the company must expose a public endpoint.